**An empty thinking block still has something to save**

With `display: "omitted"`, a `thinking` block streamed by the Claude Messages API contains only empty `thinking` strings, so it may seem to hold nothing. Its final delta, however, carries a `signature`, and your client must keep that value with the block. The same rule applies under `display: "summarized"`, where the earlier deltas carry a summary of the thinking. In either mode the block's last delta has the type `signature_delta`.